**Worked example: refusing `git push` on `main` with a Claude Code mod**

A team wants Claude to push freely from feature branches but never from `main`. A permission rule such as `Bash(npm test)` suits a fixed command or path and takes no code, but this decision depends on the branch checked out at that moment. That calls for a mod hook, a JavaScript event handler, on `tool.check`, the event where Claude Code decides whether a call may run.

```javascript
on('tool.check', { tool: ['Bash', 'Monitor'] }, async ($, e, next) => {
  const decided = await next(e)
  if (!e.input.command?.includes('git push')) return decided
  const branch = await $.process.run(['git', 'branch', '--show-current'])
  if (branch.stdout.trim() !== 'main') return decided
  return { decision: 'deny', reason: 'Push from a branch other than main' }
})
```

The second argument is the matcher, which limits the hook to Bash and Monitor calls. The tool's arguments arrive in `e.input`, so the Bash command is `e.input.command`.

Three cases follow:

1. Claude runs `git push` on `main`. The hook returns `deny`, even when a rule allows `git push`.
2. Claude pushes from another branch, or runs a different command. The hook returns `decided`, and the call gets the decision it would get without the mod.
3. The hook throws or times out. The call again gets the decision it would get without the mod. To refuse in this case, add a `.catch` handler to the hook that returns `{ decision: 'deny', reason: 'the reason' }`.

Since the hook only matches the text of the command, treat it as a reminder for Claude. Blocking pushes to `main` for everyone requires protecting the branch on the Git host.